The operations lead at a recipe website, Adaeze, hears that the bulk tagging job sent to Claude is over. Her next question is how many recipes went through and how many didn't, and her colleague is about to count replies by hand.

A batch in the Message Batches API, which processes Messages requests asynchronously, already reports this tally. In the Claude Cookbook's batch processing tutorial (October 8, 2024), the batch's `request_counts` object gives the number of requests in each state through five fields: `succeeded`, `errored`, `processing`, `canceled` and `expired`. In Python:

```python
import anthropic

client = anthropic.Anthropic()
batch = client.beta.messages.batches.retrieve("msgbatch_01GgqTz9XzriGNHzTSGZsJJ8")

print(f"Succeeded: {batch.request_counts.succeeded}")
print(f"Errored: {batch.request_counts.errored}")
print(f"Processing: {batch.request_counts.processing}")
print(f"Canceled: {batch.request_counts.canceled}")
print(f"Expired: {batch.request_counts.expired}")
```

The tutorial's four-request batch showed `processing=4` while running, then `succeeded=4` with zeros in the other four fields once it ended. Adaeze's colleague substitutes their own batch ID to get the same breakdown.